Sometimes Claude should be free to reply in words, yet should never request two tools in the same response. A file assistant that shows each requested operation to the user one at a time is an example. In the Claude API, this zero-or-one behavior comes from leaving the `tool_choice` type at its default, `auto`, and placing `disable_parallel_tool_use: true` in that same `tool_choice` object.